An escape-room owner phones to say the hint generator stopped answering, and the on-call developer wants to see whether Anthropic has limited that one venue. The venue is an end customer with a Claude Platform user profile, so a single call to `GET /v1/user_profiles/{id}` with its `uprof_` ID shows its standing. A trimmed response looks like this:

```json
{
  "type": "user_profile",
  "id": "uprof_011CZkZCu8hGbp5mYRQgUmz9",
  "enforcement_status": "unrestricted",
  "enforcement_actions": []
}
```

`enforcement_status` sums up the open restrictions and bans in one value, and `enforcement_actions` lists them. The same pair appears on each profile in create, update and list responses, so one parsing routine can handle all four calls.

If the hint generator runs on Claude Platform on AWS, read the result with care: there the enforcement fields don't always report actions.